An agent that starts on a timetable and then calls a CLI needing a secret raises two problems: what triggers the run, and how the secret gets to the tool. Claude Managed Agents addressed both on June 9, 2026. Secrets for CLIs, SDKs, and other services that authenticate through environment variables could be injected securely into the agent's sandbox using environment variable credentials in vaults. Cron-based runs with no developer-operated scheduler came from scheduled deployments.